A tide-table tool that Marek wrote for his sailing club worked in Claude for Desktop until he added a startup message to see when it launched. Since that edit, the connection has been broken. The new line was:

```javascript
console.log("Server started");
```

Marek's tool is a Model Context Protocol (MCP) server written in TypeScript, and it is STDIO-based, meaning it uses the standard input/output transport. On such a server `console.log()` must never be used. It writes to standard output (stdout) by default, and anything written to stdout corrupts the JSON-RPC messages and breaks the server.

He should remove every `console.log()` call. To keep the message, he can send it to standard error (stderr) with `console.error("Server started");`. The prohibition is specific to STDIO-based servers, since standard output logging is fine for HTTP-based ones.